**We already use auto caching on the Claude API. Is there any reason to place cache markers by hand?**

Yes, when parts of your prefix change at different rates. Auto caching, which you enable by passing `cache_control={"type": "ephemeral"}` at the top level of the request, gives you one breakpoint (the marker that ends the cached prefix), and it slides forward as the conversation grows. Explicit breakpoints let you put up to four `cache_control` markers where you choose.

Consider an insurance agent with a policy manual in the system prompt and context that differs for every claim. Placing a marker right after the manual lets that upstream tier keep hitting the cache even when the downstream per-claim context changes.